**Comparing three groups of new Claude Marketplace listings: security, development infrastructure, and marketing and creative**

Claude Marketplace is Anthropic's catalog of partner tools and services for teams that use Claude. When Anthropic announced new listings in the Claude changelog on November 4, 2026, it sorted the named partners by the kind of work they serve. The table sets three of those groups side by side.

| Kind of work | Partners named on November 4, 2026 | Number named |
|---|---|---|
| Security | Chainguard, Checkmarx, Cyera, Rubrik, Tanium | 5 |
| Development infrastructure | Datadog, Netlify | 2 |
| Marketing and creative | AirOps, Runway, Webflow | 3 |

Security was the largest of the three. Its five names, Chainguard, Checkmarx, Cyera, Rubrik, and Tanium, equal the other two groups combined. Development infrastructure was the smallest, with Datadog and Netlify as its pair. Marketing and creative work fell in between, represented by AirOps, Runway, and Webflow.

Anthropic's wording for two of the groups varied within the announcement. The group containing Datadog and Netlify was called "developer infrastructure" in the summary of new additions and "development infrastructure" where the partners were named. The group containing AirOps, Runway, and Webflow was called "creative" in the summary and "marketing and creative work" in the list of names.

The counts cover only the partners that Anthropic named as new on that date. They are not totals for each kind of work in Claude Marketplace.